In Claude Managed Agents (beta), the array named `skills` (`Skills` in the C# and Go SDKs) lists the skills attached to an agent. A skill is a reusable, filesystem-based resource that supplies domain expertise. The array is passed when the agent is created. Every item in it carries a `type` and a `skill_id`, and may also carry a `version`. A minimal item therefore has two fields, as in `{"type": "anthropic", "skill_id": "pdf"}`, which attaches Anthropic's pre-built PDF skill.